Creating, editing, deleting, getting and listing social media posts each have a tool of their own that Claude can call: `create_post`, `edit_post`, `delete_post`, `get_post` and `list_posts`, in that order. A sixth tool covers aggregated metrics for posts:

```
get_aggregated_post_metrics
```

These tools are supplied by the Buffer plugin, listed in the Claude Marketplace, which becomes usable after a person connects their Buffer account to Claude.